**Approving each response before Claude posts it**

You might want to read everything Claude produces from your personal connectors (tools set up in your own Claude account) before it reaches the channel. Choosing Allow with review does that, because each response waits for your approval. To keep your connectors out of a request altogether, pick Don't allow. The remaining option is Allow. All three are on a prompt that Claude Tag displays to you alone, before it touches your personal connectors in a channel.